**Why a file is missing after uploading a plugin or skill**

A file can go missing from an uploaded skill or plugin in Claude Desktop on third-party (3P) when the upload held only a pointer to that file. From version 20.10192.0 onward, uploads by users need the real files inside them. The app drops any symbolic links it finds in a user's uploaded plugin or skill, so linked content doesn't come along.